A developer at a small firm builds an internal tool for attorneys who spend their mornings reading contracts, deposition materials and regulatory filings just to learn what each one says. She wants software that reads them first and reports the essentials, and she would like a working example before writing her own.

This is legal summarization, a use case that Claude handles on Claude Platform. Claude can summarize legal documents, pull out the key information and speed up legal research, and it applies to contract review, litigation prep and regulatory work alike. For a starting point, the Claude Cookbook has a summarization recipe at https://platform.claude.com/cookbook/capabilities-summarization-guide. That recipe shows an example implementation of legal summarization with Claude, so she can study it before designing her own tool.